Workloads that carry data-handling requirements can still let Claude reason after a tool returns. For zero data retention the status is eligible, with one caveat to check, namely the restrictions on Covered Models. For HIPAA readiness the status is eligible as well. These statuses cover requests to the `/v1/messages` endpoint, and the Claude Platform feature that they describe goes by the name interleaved thinking.